Subagents in Claude Desktop tasks changed in v20.24353.0 (2027-01-05) for third-party (3P) deployments, with scheduled tasks excepted. Claude starts subagents only when users ask for them, and they work in the background, so Claude can answer messages in the meantime. In those tasks, a `PostToolUse` hook on the Agent tool receives the subagent's start, not its report.